For most Ruby applications that call the Claude API, a single client object created one time is the recommended setup. The reason lies in connection pooling: the Anthropic Ruby SDK gives each client instance its own pool of HTTP connections, 99 in size by default. The class that holds this per-instance pool is `Anthropic::Client`, so an application typically calls `Anthropic::Client.new` once and reuses the result.